**AppLocker and the Claude Desktop MSIX package**

AppLocker policies on Windows may restrict packaged apps by default, and that can stop the MSIX package of Claude Desktop for Windows from working. Two fixes are available: ensure that the AppLocker rules allow MSIX packages, or add Claude Desktop to the allowed applications list. Administrators should consult their organization's security policies before making either change.